**Is there a way to get FactSet data into Claude?**

Yes. The Claude marketplace has a listing called FactSet AI-Ready Data, which connects FactSet's financial data and analytics to Claude through AI-powered tools. You add it by clicking the "Add to Claude" button on the listing, found at claude.com/marketplace/plugins/factset. The listing's tagline is "Access institutional-quality financial data and analytics", and it names 24 tools, among them FactSet_GlobalPrices, FactSet_Fundamentals and FactSet_EstimatesConsensus. According to the listing, the connection is meant to enhance financial analysis, earnings estimates and investment research.